A technical writer at a pump manufacturer likes Claude's drafts of marketing copy but has only a hunch about its maintenance manuals. She wonders how to know whether Claude is actually good at that particular task. Evals answer this question. Short for evaluations, evals are systematic ways to test how well Claude performs on the specific types of tasks that matter to a user.

They are worthwhile because everyone's work is different: Claude might excel at marketing copy yet need more guidance for technical documentation in a specific domain. Running simple evals helps her:

- understand where Claude adds the most value in her workflow
- identify the tasks where she needs to provide more context or examples
- build confidence in Claude's outputs for recurring tasks